**Agent loop limits compared with `bash` and file tool limits**

The agent loop and the sandbox tools of Claude Managed Agents (beta) each have three limits, two of which they have in common.

| Part | Limits |
| --- | --- |
| Agent loop (Anthropic's servers) | Tool set, permission policies, budget |
| `bash` and file tools (sandbox) | Tool set, permission policies, environment networking |

You set the budget yourself, and its amount is expressed in cents, so "500" means $5. Environment networking is listed as a limit on the sandbox tools, while the budget is listed as a limit on the loop.